**Q: Does hookify's conversation analysis read my whole session from the first message? And what does it return?**

It isn't meant to go back that far. The analysis prompt in the hookify plugin's `/hookify` command tells the agent to focus on the most recent issues, in the last 20-30 messages, and not to go back further unless explicitly asked.

The prompt asks for findings as a structured list, with five fields per item:

- `category`: the type of issue
- `tool`: which tool was involved
- `pattern`: a regex or literal pattern to match
- `context`: what happened
- `severity`: high, medium or low

The command then has Claude present these findings to you so you can pick which ones become rules.